The BigQuery entry under **Managed MCP servers** in Claude's Enterprise Admin Console connects Claude Desktop on third-party inference to Google's BigQuery MCP server. Its **Name** is `BigQuery`, its **Transport** is **Streamable HTTP**, and its **URL** is `https://bigquery.googleapis.com/mcp`. **OAuth** is set to **Bring your own client**, with the **Client ID** and **Client secret** taken from a Desktop-app OAuth client in the organization's Google Cloud project. The **Authorization server** field holds:

```
["https://accounts.google.com"]
```